**Get Bundle Plugins before Update Bundle Plugins: the sync sequence**

Get Bundle Plugins should come first whenever you push your own copy of a plugin list to a Bundle with the Claude Tag API (beta, Claude Enterprise only). The sequence has three steps:

1. Read the Bundle's current list.
2. Merge into your copy the plugins added since your last request.
3. Send the merged list to Update Bundle Plugins.

The read matters because an update removes whatever you omit. People can edit the list in claude.ai, read-only mode included, and connecting a credential for some services makes claude.ai add Anthropic's plugin for that service.